**Hard-coding the retry model can cost the credit**

A service that routes every Claude refusal to one fixed backup model may find some of its tokens rejected. A refusal's token works only on models allowed as fallbacks for that refusal, and any other choice yields ``fallback_credit_token: is not valid for model `{model}` ``. The service can switch to an allowed model or send the request with no token. The allowed set is called the permitted fallback models, part of the fallback credit beta (`fallback-credit-2026-07-01`).